Wanting to catch every environment file at once, Aisha set the pattern `^\.env` on her Claude Code hook. She saved `.env` several times and the hook never ran.

On the FileChanged event, which runs when a watched file changes on disk, the `matcher` does two jobs. First, it builds the watch list: Claude Code splits the value on `|` and registers each piece as a literal filename in the working directory. Her regex therefore watched a file actually named `^\.env`. Second, once a watched file changes, the same value decides which hook groups run, applying the standard matcher rules to the changed file's basename.

The fix is to list real filenames:

```json
"matcher": ".envrc|.env"
```

That value watches exactly `.envrc` and `.env`. Regex patterns are not useful for building this list.